**Must I upload a test file to confirm the server can reach its storage?**

*Experienced with both Compose and Kubernetes, new to self-hosted Claude Managed Agents.*

The server tests its file store, the bucket or directory behind the Files API preview, when it starts, and logs the result. Filter the logs for `file store` to see it. On Docker Compose:

```bash
docker compose logs cma-server | grep 'file store'
```

On Kubernetes, where each server runs the test:

```bash
kubectl -n cma-server logs -l anthropic.com/role=server --tail=-1 | grep 'file store'
```

A ready store produces `the file store works: the server wrote, read and deleted an object`. A failure logs `the file store failed its check`.